The build-dashboard skill, part of the data plugin in Anthropic's knowledge-work-plugins repository, includes a pre-aggregation pattern for large datasets. It recommends summarizing data before embedding it in the HTML dashboard instead of embedding raw rows and aggregating them in the browser. Its illustration swaps a 50,000-row `RAW_DATA` array for a compact `CHART_DATA` object with three parts: a 12-row monthly revenue series, a 10-row top-products list and a few KPI (key performance indicator) totals.

```javascript
// DON'T: embed 50,000 raw rows
const RAW_DATA = [/* 50,000 rows */];

// DO: pre-aggregate before embedding
const CHART_DATA = {
    monthly_revenue: [
        { month: '2024-01', revenue: 150000, orders: 1200 },
        { month: '2024-02', revenue: 165000, orders: 1350 },
        // ... 12 rows instead of 50,000
    ],
    top_products: [
        { product: 'Widget A', revenue: 45000 },
        // ... 10 rows
    ],
    kpis: {
        total_revenue: 1980000,
        total_orders: 15600,
        avg_order_value: 127,
    }
};
```